Anthropic's list of unauthorized firms names companies that are not authorized to buy or sell Anthropic shares, and Anthropic updates it periodically based on current information. When a firm is removed, that does not mean Anthropic recognizes or approves any related investment vehicle. Investors should keep validating any purported Anthropic investment independently, because Anthropic does not recognize unapproved transfers or interests based on special purpose vehicles (SPVs).